**The recorded run of the knowledge-wiki quickstart**

The knowledge-wiki quickstart in anthropics/claude-quickstarts has one recorded run, made on its default `core` tier of 8 filings. It took 23 minutes and cost about $16 at list price. Claude Haiku 5.5 powered the agents that read, Claude Sonnet 5.5 served as the lead agent and as the raw-documents baseline, and thinking was left at the platform's default. No figure was recorded for any other tier. A user's own run will vary with model choice and with API pricing at the time.